**Fetching managed agents from a terminal with an API key**

Someone with an API key stored in `$ANTHROPIC_API_KEY` can retrieve agents straight from a shell. The key travels as `Authorization: Bearer`, next to a version header and the header value for the Managed Agents beta. No request body is involved, since this is a `GET`. The target is the Claude API host `api.anthropic.com` and the path `/v1/agents`, known as List Agents.

```bash
curl https://api.anthropic.com/v1/agents -H 'anthropic-version: 2026-10-21' -H 'anthropic-beta: managed-agents-2026-04-01' -H "Authorization: Bearer $ANTHROPIC_API_KEY"
```